Adding `client_id=<IDENTITY_CLIENT_ID>` to an Azure managed identity token request picks one of several user-assigned identities, and Azure recommends including it every time. Leaving it out has two possible results for Claude API federation. If the resource also has a system-assigned identity, the request silently returns that identity's token, which then fails the Anthropic federation rule's `oid` (object ID) match. Otherwise the request fails outright as soon as a second user-assigned identity is attached.